**`does not belong to this organization`, or `this account` on two platforms**

`fallback_credit_token: does not belong to this organization` reports that a retry carrying a fallback credit token came from another organization than the refused request did. The response is a 400 `invalid_request_error`. Its last words change to `this account` on Amazon Bedrock and on Claude Models on Google Cloud (Google managed). In either wording, the remedy is to send the retry with the same credentials as the refused request. Fallback credit, in beta as `fallback-credit-2026-07-01`, lets a refused request move to another model without a second charge for caching the conversation.